The first draft of egress rules for an aquarium's water-quality assistant allows only HTTPS to Anthropic. The developer wants Claude to reach sensor tools on the private network, and that single rule is not enough.

An MCP tunnel on Claude Platform (research preview) links a workspace to private Model Context Protocol (MCP) servers, and it needs three outbound paths:

- **Setup component to `api.anthropic.com`:** 443 TCP, used during provisioning and token rotation.
- **cloudflared, Cloudflare's connector, to the tunnel edge:** 7844 on both TCP and UDP, toward `198.41.192.0/19` and `2606:4700:a0::/44`, used at runtime.
- **Anthropic's proxy to the upstream MCP servers:** whichever ports and protocols those servers are configured with, used at runtime.

The draft covers the first path only. The developer adds port 7844 for both address ranges and both protocols, then allows the proxy to reach the sensor servers.